A marina's kiosk has a single button labeled "Conditions now." Each press should make the model call the weather function, with no chance of a chatty reply in its place. The kiosk runs on Claude Haiku 5.5.

Claude Haiku 5.5 (`claude-haiku-5-5`) accepts forced tool calls, so the `tool_choice` parameter of the Claude Messages API can name the tool to call. With a `get_weather` tool defined in the request's `tools` parameter, this value forces a call to it:

```json
{
  "tool_choice": { "type": "tool", "name": "get_weather" }
}
```

The `tool` type selects one specific tool, and `name` says which. This works only on models that accept forced calls. Moving the kiosk to Claude Opus 5.6 or Claude Sonnet 5.6 would produce a 400 error for the same value. Forcing is also unavailable on any model when manual extended thinking, `thinking: {"type": "enabled"}`, is on.